**I live in the terminal and have `ant` installed. Which subcommand measures Claude tokens, and what flags does it want?**

Use `ant messages count-tokens`, the command-line route to the Claude API's token counting endpoint. The model ID goes in `--model` and the message to be counted goes in `--message`:

```sh
ant messages count-tokens --model claude-opus-5-6 \
  --message '{role: user, content: "@./CLAUDE.md"}' \
  --transform input_tokens -r
```

In this example the message content points at the file `./CLAUDE.md` through an `@` prefix, and `--transform input_tokens -r` picks out the count. Because token counts are model-specific, give `--model` the same ID you'll use when you run inference.